Adjectives give a machine nothing to verify and a customer nothing to act on, which makes them unquotable. What does get quoted is a specific fact that can be checked, written as a full sentence: a starting price with a duration, named towns, a concrete response time, a founding year and license number. "Emergency service, 7 days, usually on site within 2 hours." works where "Fast, reliable response when you need us most." does not. This pattern is set out in content_rewrite.md, from the seo-ai-visibility skill in Anthropic's small-business plugin.